For integration tests of a crossword-hint app, a developer runs a fake server on her laptop that imitates Claude API responses. She has been editing her shell settings back and forth to aim the Anthropic CLI (`ant`) at it. The global `--base-url` flag overrides the API host on the command that carries it:

```sh
ant models list --base-url http://localhost:8080 --format json
```

Because the flag is global, it can be added to any `ant` command, so only the test commands need it. The environment variable `ANTHROPIC_BASE_URL` is the other way to override the host. From `ant` 2.17.0, passing `--profile <name>` makes a request ignore that variable, along with `ANTHROPIC_API_KEY` and `ANTHROPIC_AUTH_TOKEN`.